**The `does not support tool types` error**

`does not support tool types` is the wording of a 400 `invalid_request_error` from the Claude API. It covers every Anthropic-defined tool type that the requested model doesn't support, with computer use being just one example. For Claude Opus 5.5 and an unaccepted computer use version, the message begins `'claude-opus-5-5' does not support tool types: computer_20251124.` The tool types that the model does accept are listed after the phrase `Did you mean one of`.